**Q: I've inherited an eval from a colleague and I'm about to go through the audit checklist from Anthropic's workshop. Anything quick I should do before digging into the details?**

Confirm that the eval runs at all. The eval-audit-and-sweep skill, in the rightmodel folder of Anthropic's anthropics/cwc-workshops repository, suggests two options before auditing further: run the eval once end-to-end on the cheapest available model, or search for results from previous trials. Its audit guide gives the reason directly: "A surprising number of eval-quality discussions turn out to be about code that does not currently run." The guide offers this step as something to consider, ahead of its checks on task design, harness design, metrics hygiene and grader design.